A graduate student in ecology, Tunde, was tidying the scripts that process his bird-count data. He thinks best out loud, and he had a practical question before trying speech with Claude Code: would he get one spoken command and then silence, or could he carry on a back-and-forth and hear how the work went?

The feature is built as a continuing exchange. Once Tunde selects Talk to Claude in a Claude Code session on web or desktop, Claude Code keeps the conversation going. It does what he asks and then reports back. He can say what he wants changed in a script, get Claude Code's report on it, and make his next request in the same voice conversation.

Voice in Claude Code is in beta on Pro, Max, Ultra, and Team plans, so Tunde needs one of those.